**Q: Our logging truncates API errors at about 70 characters, and all I can see is `'claude-opus-5-5' does not support tool types: computer_20251124.` Am I missing anything useful after that?**

Yes, the part you're cutting off holds the fix. When a request includes an Anthropic-defined tool type that the chosen model doesn't support, the Claude API returns a 400 `invalid_request_error`. The message opens with the model name and the rejected type, and later lists the types that model does accept, after the words `Did you mean one of`. Your line is how the message begins when Claude Opus 5.5 on the Claude API receives the computer use tool version `computer_20251124`. The same format applies to any unsupported Anthropic-defined tool type, not only computer use, so log the whole message and pick a type from the list.